**Fixing a memory from the command line**

A one-off correction to a Claude Managed Agents memory store (beta) can be made from a terminal with the `ant` CLI, with no SDK code. Look at the current text first with `ant beta:memory-stores:memories retrieve`. Save the corrected text to the existing entry with `ant beta:memory-stores:memories update`. If the entry doesn't exist yet, add it using `ant beta:memory-stores:memories create`, which doesn't overwrite.